A company may be "aggressive on pricing experiments, conservative on children-touching features", so Anthropic's product-legal plugin records a risk appetite of conservative, middle or aggressive along with such category-specific deviations. Beside it the practice profile keeps what keeps the team up at night, in the user's words, and the general counsel's recurring question. The same block lists the product, consumer or B2B, regulators, international regions, consent decrees or active matters, company stage, jurisdiction footprint, and investor-driven overlays such as board reporting, D&O constraints and public-company disclosure gating. The cold-start-interview template heads this block "Who we are".